`event.evaluated_permission` is the gate for a custom tool call in a Claude Managed Agents (beta) Python client. It arrives on `agent.custom_tool_use`, the event for a tool that your client runs. With `allow` the tool runs, with `ask` it runs only after approval, and with any other value it doesn't run. `event.name` and `event.input` go to the approver and to the tool. Both helper functions below are your own, and an `ask` decision is also sent as `user.tool_confirmation` before the tool runs.

```python
match event.evaluated_permission:
    case "allow":
        allowed = True
    case "ask":
        allowed = approved_by_user(event.name, event.input)
        # Send user.tool_confirmation here.
    case _:
        allowed = False
if allowed:
    result = call_tool(event.name, event.input)
```